**An agent on the Claude API with no `while` statement**

Building directly on `client.messages.create` in Python means writing each stage of the agent yourself: send the request, test whether `stop_reason` is still `"tool_use"`, run the tools, add the results to `messages`, and repeat. You also catch tool failures, shape the result blocks, and maintain the history. A developer who would rather supply only the tool functions and the opening message can hand all of that work to the SDK. The feature that takes it over is the tool runner, reached in Python through the beta namespace as `client.beta.messages.tool_runner()`.